**Project knowledge files and attachments in a member's claude.ai export**

A member's own claude.ai export never includes the contents of files uploaded to a project's knowledge or attached to a conversation. This is a security policy on claude.ai. It applies to both ways of importing into Claude Desktop on third-party (3P): **Sign in to claude.ai** and **Choose a downloaded file**. Imported chats keep the messages that referenced an attachment, but not the file itself.